A genealogy website's research plugin includes a census extract made of near-identical rows. The developer trial-checks the repository, gets `valid: true`, and spots one unfamiliar note beside the plugin's name: `marketplace_sync_plugin_not_scannable`.

That code is a warning from marketplace validation in the Claude Enterprise Plugins API (`validate_repository` or `validate_archive`). It is an estimate that the plugin's files are too repetitive for the content scan, which refuses a version whose files unpack to more than 50 times the size of the archive Anthropic stores, a limit Anthropic can change. Removing or shortening the repetitive file is the fix.

Two cautions apply. The warning shows up even in organizations that do not scan plugins, so its presence reveals nothing about that setting. Its absence proves little as well, since a scan can end `errored` for a plugin that never drew the warning.